**Adding plugin hooks beyond `hooks/hooks.json` in Claude Code**

A plugin author who already keeps hooks in `hooks/hooks.json` can add more without moving that file. Claude Code combines the contents of `hooks/hooks.json`, when it exists, with anything the plugin manifest declares, so both sets load. The extra hooks can live in a separate `.json` file, be written directly in the manifest using the same structure as `hooks` in `settings.json`, or be listed in an array holding both kinds. The place to declare them is the `hooks` key of `plugin.json`, the manifest in the plugin's `.claude-plugin/` directory.